CoCounsel Legal, the plugin that runs Westlaw Deep Research in Claude, supports continuing work on a research question after the first report. A user can ask follow-up questions in the same conversation, and the research does not have to be restarted. A user can also come back to a completed CoCounsel Legal research conversation and retrieve the report at a later time.